**What gets deleted from the bus-route planner?**

Before approving a rewrite, the manager of a school-bus routing tool asks which parts of the current code would disappear. Today the tool drives Claude through a Messages API loop that its developer wrote by hand.

With Claude Managed Agents (beta), four responsibilities leave the codebase:

1. **History.** A session, the server-side resource that the client exchanges events with, stores the conversation, so no array is resent each turn.
2. **Built-in tool calls.** These run automatically inside the sandbox. The code that iterates `tool_use` blocks and returns `tool_result` messages goes away, though custom tools still need handling through `agent.custom_tool_use` events.
3. **The sandbox.** The session's sandbox covers code execution, file operations and bash.
4. **The stopping rule.** The session emits `session.status_idle` once the agent has nothing more to do.

Teams on Amazon Bedrock should expect parts of the general migration to differ.